**Moving a Console CMEK routine into a script**

Suppose an administrator knows how to set up a customer-managed encryption key (CMEK) by hand in the Claude Console and now wants a script to do it on Claude Platform. The step done with **Add key** becomes the Admin API call that creates an external key. The step done with **Verify** becomes the Admin API call that validates that external key. In the Python SDK, these are `client.organization.external_keys.create` and `client.organization.external_keys.validate`.